One explicit breakpoint plus top-level automatic caching is the robust prompt caching shape for agent loops on the Claude API. The explicit `cache_control` breakpoint goes on the static prefix, the part of the request that does not change. Automatic caching, enabled at the top level of the request, covers the tail: the conversation turns that accumulate as the loop runs. The two mechanisms are used together in the same request.